**The top-left origin of Claude API coordinates**

The coordinate origin for images in the Claude API is the top-left corner of the image that Claude processes, meaning your image after any resize. Bounding boxes, click points and UI element locations are all pixel positions measured from that corner. Claude also pads each image up to a multiple of 28 pixels, but the padding is added along the bottom and right edges. The origin therefore stays in place, and no offset needs to be subtracted from a returned point to account for padding.